**Walls in eval hill-climbing**

A wall is a feature whose score has not moved in three rounds of hill-climbing, the cycle of editing a Claude-powered app and re-running a fixed eval. Writing yet more content for that feature is a mistake at this point unless a diagnostic question has been asked first: where does the failure come from? It may be the grader's, it may be the harness's (the code that runs the eval), or it may be structural. That check comes before any further content is added.